**Which GitHub access Claude uses: a member's or the Claude GitHub App's**

A member's own Claude Code cloud sessions reach repositories with that member's GitHub access. Features such as Code Review and Claude Tag work through a different path, in which Claude acts as the Claude GitHub App on the repositories of accounts linked to the Claude organization. **Only allowed accounts can be linked** (Team and Enterprise plans) restricts that linking. Members can still connect GitHub to Claude while it is on, so it is not a dependable limit on which repositories their cloud sessions can reach.